Grading practice exams, a tutor sees solutions that reword the question, hide the final answer until the last line, and then trail off. She wants a skeleton to hand out.

The LaTeX template in Anthropic's math-olympiad plugin, in `presentation_prompts.md`, provides one. Its Problem section restates the problem exactly, with no paraphrase. Its Solution section opens with a theorem stating the full result, including a yes/no answer or specific value, "so the reader isn't kept in suspense." Lemmas that are reused or structurally load-bearing come before the main proof. The proof proceeds in bold named steps and ends with a Conclusion step of one or two sentences.

```latex
\section*{Problem}

\section*{Solution}

\begin{theorem}
\end{theorem}

\begin{proof}[Proof of Theorem]
\textbf{Step 1: [Descriptive name — what this step accomplishes].}

\textbf{Step 2: [Name].}

\textbf{Step $n$: Conclusion.}
\end{proof}
```